Every afternoon Gareth, a property manager, copies text out of an online service he uses and pastes it into Claude. He would like to know whether Claude can be linked to that service instead.

The Connectors tab of Claude's unified directory answers the question, because it shows the catalog of services that Claude can be connected to. It sits in the same view as skills and plugins.

Gareth opens Claude or Claude Desktop and clicks "Customize" in the left sidebar, or on the web goes to claude.ai/customize. He selects the Connectors tab, opens the Discover tab, and looks for his service. If it is listed, he clicks "Connect" on it, which starts the authentication flow for that service.